A school administrator, Priya, has heard that Opus is the recommended starting model for knowledge work. Her organization's Claude account opens on Sonnet, and a draft enrollment summary came back with one part unfinished. She assumes she is on the wrong model and should change it straight away.

Her setup is normal. Some Claude plans and organizations start users on Sonnet, and anyone with that default should start there. When a result falls short, Priya first checks that her prompt and files gave Claude what it needed, then raises effort, the setting that signals how hard the model should work. It sits in the model menu next to the send button. Only if the summary still falls short does she switch to a more capable model such as Opus, provided her plan includes it and her admin lets it appear in the menu.